**Q: We run Claude Desktop on 3P with the Enterprise Admin Console, and none of our users has seen the "older servers" notice. I assume that means we're exempt?**

You aren't exempt. The security change behind the notice "Claude may stop connecting to some older servers" also applies to Claude Desktop on third-party (3P) with the Enterprise Admin Console. The difference in that setup is only that users don't see the notice. The steps for handling the notice and checking HTTPS and SSH servers apply to two deployments: Claude for Government and Claude Desktop on 3P. Since your users get no prompt in the app, plan the server checks yourself, and have your servers ready by January 4, 2027.